**Retiring one secret without addressing the whole vault**

A vault in Claude Managed Agents (beta) might hold several credentials, of which only one is no longer wanted. Two different requests target that single secret. A `POST` to `/v1/vaults/{vault_id}/credentials/{credential_id}/archive` archives it, and a `DELETE` on `/v1/vaults/{vault_id}/credentials/{credential_id}` deletes it. The API defines these as separate operations, named ArchiveCredential for the former and DeleteCredential for the latter.